A company that sells a contract-review tool built on the Claude API wants to route some customers' requests so that Anthropic doesn't retain their data. The engineer who inherited the account has no idea whether the organization was ever set up for that.

What she needs to confirm is Legacy ZDR (zero data retention), which Claude Platform requires if you separate end-customer traffic by workspace. End customers are the companies that buy your product. The check is done in the Claude Console: open the Data retention page at platform.claude.com/data-controls/retention and read the setting of a new workspace. An organization without Legacy ZDR has workspaces with standard data retention. If that is what she finds, her next step is to ask the Anthropic account team about getting Legacy ZDR.